# The boundaries of a Chat conversation in Claude Desktop on 3P

Claude Desktop on third-party (3P) offers tasks and Code sessions, which have granted folders and a code-execution environment, and Chat, which gives Claude a deliberately small set of tools. Four limits define Chat.

**Filesystem.** Claude is confined to the conversation's uploads and scratch directories, its own transcript and saved tool results (read-only), the memory that the conversation uses, and live artifacts, designs, and slide decks, which it can change only with its artifact tools. Two kinds of reading go further: folders added to a project and, in Claude Desktop 19.56994.0 or later, the user's earlier chats and tasks.

**Execution.** Chat has no shell access on the host. When advanced file analysis (running code against files in a local sandbox) is off, the sandbox VM is never started for Chat. When it is on, code executes inside the sandbox only, never on the host itself.

**Supervision.** Every Chat conversation uses the default permission mode. Auto mode and other reduced-supervision modes are rejected whatever value `autoModeEnabled` has.

**Escalation.** A chat can't become an agentic session, because the tools that launch Code sessions or dispatch background agent tasks are removed. Faced with a request beyond Chat's capabilities, Claude says so and suggests starting a task.

The app applies these restrictions to Claude itself, not merely to the interface. Plugins are the exception: a plugin that the conversation loads has hooks and mods that run on the device as the user, so some of the restrictions don't apply to it.